Greg, a warehouse supervisor, has one narrow question about his heart results, yet his Function account holds tests on hormones, liver, kidneys and much else. He has been considering retyping only the heart values into Claude by hand, on the assumption that linking the account would load everything at once.

The Function Health connector makes that workaround unnecessary. It lets Function members on Claude Pro, Max, or Ultra in the United States ask health questions about their lab results. When a user asks a health-related question, Claude pulls only the data it needs to answer that specific question. The full health record isn't accessed unless it is relevant to what is being asked.

So Greg can connect Function Health and type "How's my heart health?". A wider request, such as "Summarize my overall Function lab results", makes more of his data relevant.